**Worked example: from an image to a `TickerList` object with Claude and LlamaIndex**

"Multi-modal", published in the Claude Cookbook by Ravi Theja on March 8, 2024, shows image understanding and reasoning with LlamaIndex's `AnthropicMultiModal` class. After describing a local image and an image from a URL, it turns to its third task, extracting structured output. This Python example reproduces that task and assumes `ANTHROPIC_API_KEY` is set and `ark_email_sample.png` is downloaded.

```python
from pydantic import BaseModel
from llama_index.core import SimpleDirectoryReader
from llama_index.core.program import MultiModalLLMCompletionProgram
from llama_index.multi_modal_llms.anthropic import AnthropicMultiModal

class TickerInfo(BaseModel):
    """List of ticker info."""
    direction: str
    ticker: str
    company: str
    shares_traded: int
    percent_of_total_etf: float

class TickerList(BaseModel):
    """List of stock tickers."""
    fund: str
    tickers: list[TickerInfo]

image_documents = SimpleDirectoryReader(input_files=["ark_email_sample.png"]).load_data()

prompt_template_str = """\
Can you get the stock information in the image \
and return the answer? Pick just one fund.
Make sure the answer is a JSON format corresponding to a Pydantic schema. The Pydantic schema is given below.
"""

anthropic_mm_llm = AnthropicMultiModal(max_tokens=300)
llm_program = MultiModalLLMCompletionProgram.from_defaults(
    output_cls=TickerList,
    image_documents=image_documents,
    prompt_template_str=prompt_template_str,
    multi_modal_llm=anthropic_mm_llm,
    verbose=True,
)
response = llm_program()
print(response)
```

`MultiModalLLMCompletionProgram` is LlamaIndex's multi-modal Pydantic program. It is given the schema class, the image, the prompt template and the multi-modal LLM. The template requests the stock information for a single fund, formatted as JSON that follows the Pydantic schema.

The recorded run, whose code names no Claude model, printed this line:

```
fund='ARKK' tickers=[TickerInfo(direction='Buy', ticker='TSLA', company='TESLA INC', shares_traded=93664, percent_of_total_etf=0.2453)]
```

Each value fits its declared type. The outer `TickerList` carried the string `fund` and a `tickers` list with one `TickerInfo`, in which `shares_traded` was the integer 93664 and `percent_of_total_etf` was the float 0.2453.